**Claude Code fails to create a worktree with `The repository git config has a conditional include (includeIf)`. I use `includeIf` in my global git config, so I guess that has to go?**

Leave your global config alone, because an `includeIf` there doesn't trigger this error. The one that matters is in the repository's own `.git/config`. Fix it in three steps:

1. Take the settings that the `includeIf` pulls in and put them directly into `.git/config`.
2. Delete the `includeIf` from that file.
3. Retry creating the worktree.

The repository keeps those settings, now written inline rather than through a conditional include.